**Measuring what a plugin's MCP tools add to context**

The context taken by a Claude Code plugin's MCP tools is missing from the estimate that the shell command `claude plugin details` prints, because tool schemas are resolved at runtime and left uncounted. Hooks also have no estimate or per-component row there, for a different reason: they are harness-only and cost nothing in model context. To get the MCP number, start a Claude Code session with the plugin enabled, run `/context`, and read the category named `MCP tools`.